**Read timeout: stop refreshing and relink**

A read timeout on a Linked billing token refresh (Claude Platform OAuth, beta) means that no answer came from `auth.claude.com` in time. The refresh might still be running, so that refresh token must not go out again. Stop refreshing the customer and link them again. A connect timeout calls for the opposite handling. Like any request that couldn't reach `auth.claude.com`, it means the refresh token wasn't sent, and you can send it again later.